A research chemist uses Claude Opus 5 in Claude Desktop through her lab's third-party (3P) deployment. Some requests are quick unit checks and others are long analyses, and she has been writing "try harder" or "keep it light" into her prompts. She has also been hunting for a switch that turns extended thinking off for the easy ones.

The effort selector is the control she wants. Claude Desktop v1.24012.9, released on 2026-07-24, added a five-level effort selector for Claude Opus 5 in the model picker for third-party deployments. She opens the model picker and chooses one of the five levels for Claude Opus 5. She can stop looking for the thinking switch: the release stated that extended thinking is always on for Claude Opus 5.